Moving from one client engagement to another in Anthropic's litigation-legal plugin (claude-for-legal repository) comes down to rewriting one line in the practice-level CLAUDE.md:

```
Active matter: <slug>
```

Before that edit, Claude is to check for `matters/<slug>/matter.md` and to suggest the `new <slug>` subcommand when the file is missing. After it, the user sees a summary of `matter.md` as a way to verify that the intended matter is now active. The command is `/litigation-legal:matter-workspace switch <slug>`.